To bring a patient and a provider together in an Android video app, one design has both of them join by the topic of their appointment. Controls for mute, video and share are rendered according to role. The Android Video SDK guide in the Zoom plugin for Claude, found in the partner-built section of the anthropics/knowledge-work-plugins GitHub repository, names this scenario the telehealth mobile room.